`quote_mismatch` is the note that the `/tabular-review` skill of Anthropic's corporate-legal plugin places on a cell whose supporting quote fails verification. A quote fails if it is composed, paraphrased, reconstructed, or cannot be located at the cited span. The skill tells Claude to downgrade that cell to `needs_review`, flag the whole column, and expand the spot-check to the rest of the column rather than assume the other rows are clean. Its reasoning is that one fabricated quote is enough to justify widening the check.